**Which stored files can come back out of the Files API**

Generated files can be retrieved from the Claude API's Files API, while uploaded ones cannot. A chart made by the code execution tool, a file created by a skill, or output that a Managed Agents agent saved under `/mnt/session/outputs/` is available for download. A PDF that you uploaded yourself is not, and asking for it returns a 400 error ("not downloadable"). The metadata field that reflects this is `downloadable`, which is `false` for your own uploads.